**Showing the interface that a server ships with its tool**

Rafael is building a travel-planning app with the TypeScript Agent SDK. The MCP server he connects to attaches a ready-made map view to its search tool, yet he has been rebuilding that view by hand.

He can load the server's version. When a server attaches an MCP Apps UI resource to a tool, the tool's `_meta` in the `tools` array of `McpServerStatus` holds the resource's `ui://` URI, in `ui.resourceUri` or in the older top-level spelling `ui/resourceUri`:

```typescript
function uiUri(meta?: Record<string, unknown>) {
  const ui = meta?.ui as { resourceUri?: string } | undefined;
  return ui?.resourceUri ?? (meta?.["ui/resourceUri"] as string | undefined);
}
```

Rafael fetches that URI with `readMcpResource()` and renders the resource in his own application. `_meta` requires Agent SDK v0.3.280 or later, and Claude Code sends it only when the `capabilities` array of the `system` message with subtype `init` lists `mcp_tool_ui_meta_v1`.